Late on a Friday, Ingrid checks the link between Claude Code and her publishing company's in-house GitHub server before heading home. The result looks half finished, and she starts drafting a ticket to the network team:

```
Connection test passed, but a second test could not run.
```

She can hold the ticket for now. On a GitHub Enterprise Server (GHES) connection, available for Claude Code on Team and Enterprise plans, this message concerns a second test that connects the way Anthropic-hosted cloud sessions do. The remedy for this wording is to try again in a few minutes. Ingrid can do that in **Organization settings > Git providers**: open the connection's **More options** menu and choose **Test connection**. The similar message `Connection test passed, but a second test failed.` has a different fix, which is allowing all of Anthropic's outbound IP addresses if the instance is behind a firewall.